# Troubleshooting: cancelling streamed requests on mid-2023 versions of the Anthropic TypeScript SDK

This entry is for projects pinned to a 0.5.x or 0.6.0 release of anthropic-sdk-typescript, Anthropic's TypeScript client for the Claude API. A signal here means an object that the caller passes with a request and can mark as aborted in order to cancel it. Streaming means receiving the reply in pieces instead of all at once.

**Symptom: the `signal` request option seems unsupported.**
Check the installed version first. The client gained support for a `signal` request option in version 0.5.5, released on 2023-07-13. A project still on 0.5.4 predates that feature and needs an upgrade to use it.

**Symptom: a streaming request throws the moment it is made.**
Look at the state of the signal at the time of the call. Version 0.5.8, released on 2023-07-22, changed streaming so that a request throws an error immediately when the signal passed in has already been aborted. If the same signal was aborted earlier and then handed to a new streaming request, the immediate error matches that change. Pass a signal that has not been aborted.

**Symptom: type checking of streaming calls differs after an upgrade.**
Find out whether the upgrade crossed 0.6.0. That release, dated 2023-08-12, improved the types of the streaming params, meaning the TypeScript types of the parameters used for streamed requests. Compare the call against the types in the installed version.

**Order of the three changes**

1. 0.5.5 (2023-07-13) introduced the `signal` option.
2. 0.5.8 (2023-07-22) made an already aborted signal fail a streaming request at once.
3. 0.6.0 (2023-08-12) improved the streaming params types.